An assistant secretary has a stack of attachments from a special committee meeting, including a banker's valuation, a signed waiver and a slide deck. He needs a way to label them so the record refers to each one clearly.

The board-minutes skill in the corporate-legal plugin of Anthropic's claude-for-legal repository treats such attachments as exhibits and has Claude number them in the order they appear: Exhibit A, B, C. Order of appearance sets the letter, whatever the type of document.

The skill lists six common exhibits: the management presentation, financial statements, valuation reports, legal opinions, waivers of notice and consents. All three of his documents fit that list. If the waiver of notice appears first, it becomes Exhibit A, and the valuation report and the presentation take B and C according to which appears next.